For safety research, model development and related purposes, Anthropic may use, store, share and/or publish the data that jailbreak testers send it, with no time limit and without owing the tester anything further. This reaches all data submitted in connection with the Program, including data that goes through Anthropic's products and services. A person agrees to these terms as a participant in Anthropic's Model Safety Bug Bounty Program, which runs through HackerOne.